`resource` and `authorization_servers` are the two fields to set in an MCP server's `/.well-known/oauth-protected-resource` response when OAuth is carried by an MCP tunnel on Claude Platform (research preview). The first holds the MCP server's tunnel URL. The second is an array listing the authorization server under its tunnel hostname:

```json
{
  "resource": "https://mcp.<tunnel-domain>",
  "authorization_servers": ["https://auth.<tunnel-domain>"]
}
```

Replace `<tunnel-domain>` with the domain assigned to your tunnel.